A front-end developer's app has folders with square brackets in their names, one of them `[user-id]`. He wants to block reads of the `.env` files inside those folders and worries that the brackets will be taken as a wildcard.

In the glob patterns of Anthropic Sandbox Runtime (srt), brackets normally define a set of characters, and whatever stands between them is a member, even `*` or `?`; `[*]` matches a `*` in a name. Brackets that spell no set are treated as the text they are, on every platform. That happens when a range inside them runs backwards, as in `[user-id]` or `backup[2024-01-15]`, or when they are empty, as in `list[].ts`. The rest of the entry is still a pattern, so he can write:

```json
{
  "filesystem": {
    "denyRead": ["app/**/[user-id]/*.env"]
  }
}
```

Here `[user-id]` is the literal folder name, while `**` and `*` keep working as wildcards.